A refund that is missing from a bank statement right after a move to the Claude Team plan may simply still be on its way. For a Pro, Max, or Ultra subscription purchased directly from Anthropic, the prorated refund for unused time is issued roughly 24 hours after the Team payment clears, and some banks need several additional business days to show it. No manual cancellation is needed in this case, because upgrading in place to Team cancels the individual subscription automatically. Google Play and Apple App Store purchases follow different processes.